Connections to financial data, specialized Skills for institutional-grade analysis and frameworks, and implementation support from experts are available together in one Anthropic offering. A firm that wants Claude to reach its data providers, apply institutional-grade frameworks and be rolled out with expert help is describing all three parts of that package, which is called Claude for Financial Services.